**Q: My manager wants a link she can bookmark that says how long Anthropic will keep each Claude model around. We use Claude Haiku 4.5 today but may switch. What do I send her?**

Send the Model deprecations page:

https://platform.claude.com/docs/en/about-claude/model-deprecations

It publishes two things for every Claude model: the lifecycle status, and the retirement commitment. Since all models are covered, the bookmark stays useful if you move from Claude Haiku 4.5 to another model such as Claude Haiku 5.5.

To give her a concrete case, Claude Haiku 4.5 has the status Active (legacy), and Anthropic's commitment is retirement not sooner than October 15, 2026. That date is the earliest possible retirement, which is worth pointing out when you forward the link.